A student joins a seminar twenty minutes late and wonders whether she can ask the AI about what she missed. Lucia, who develops the university's Windows meeting client, wants the app to state the current rule on screen.

The rule is a `MeetingAICompanionQuerySettingOptions` value in the Zoom Meeting SDK for Windows, governing AI Query, the AI Companion question feature. The partner-built Zoom plugin's AI Companion example describes three of the values:

- `MeetingAICompanionQuerySettingOptions_WhenQueryStarted`: all can ask about discussions since the AI started.
- `MeetingAICompanionQuerySettingOptions_WhenParticipantsJoin`: participants can ask about discussions since they joined.
- `MeetingAICompanionQuerySettingOptions_OnlyHost`: only the host can ask questions.

Other settings exist as well. Changes reach the app through `onQuerySettingChanged(MeetingAICompanionQuerySettingOptions eSetting)`, where Lucia can switch on `eSetting` and update the label.